Having no usable credit and having no billing set up sound alike, yet Linked billing (Claude Platform OAuth, beta) can report them differently. A customer organization that can't be billed, such as one without billing set up, can cause a Claude API refusal with `user_profile_not_billable`. A customer whose account holds no credit able to pay is grouped with those who hit their cap on spend through your app or their organization's monthly spend limit. All three get `linked_organization_spend_limit_reached`.